**Q: `app.sendMessage` in my MCP App came back with `isError: true`. What does that mean for my UI?**

Treat the message as not accepted by Claude, and say so with a status such as "Claude didn't take the request." Keep the button usable so that the user can try again, and don't retry in code.

A malformed request is one possible cause, but it doesn't always show up this way: it either returns a result with `isError: true` or rejects the promise. Your TypeScript should cover both paths:

```ts
let message = "Continue in the conversation.";
try {
  const { isError } = await app.sendMessage({
    role: "user",
    content: [{ type: "text", text: "Plan three dinners from this shopping list: milk, eggs, rice, and spinach." }]
  });
  if (isError) {
    message = "Claude didn't take the request.";
  }
} catch {
  message = "The request couldn't be confirmed.";
}
```